**Q: I registered an OpenTelemetry tracer provider for my whole Python app. I guess every Anthropic client is now stuck emitting spans unless I tear the provider out?**

No, spans can be switched off per client. Pass `open_telemetry=False` to the constructor in the Anthropic Python SDK:

```python
from anthropic import Anthropic

quiet_client = Anthropic(open_telemetry=False)
```

That argument turns OpenTelemetry spans off for `quiet_client` alone, so the provider you registered with `trace.set_tracer_provider(provider)` can stay in place. A common arrangement is to hold two clients: a plain `Anthropic()` for the Claude API calls you want traced, and `quiet_client` for the calls you don't. Route each call through whichever client matches what you want to see in your traces.